`--api-key-stdin` and `--auth-token-stdin` pass a credential to the Anthropic CLI (`ant`), and they provide the exception to a failure rule that applies from version 2.17.0. Under that rule, a request made with `--profile <name>` fails if the named profile does not exist or is not logged in. When either of the two stdin flags supplies a credential, the missing or logged-out profile does not cause that failure.